Before going on leave, Sofia, the founder of a three-person startup, wants her co-founder set as an admin of their Claude API Workspace. She is comfortable in a terminal and would like one command to do it.

The Claude API's Update Workspace Member endpoint, a beta organization endpoint, changes a User's role in a Workspace. Sofia sets `WORKSPACE_ID` to the Workspace's ID, `USER_ID` to her co-founder's User ID and `ANTHROPIC_API_KEY` to her key, then runs:

```bash
curl https://api.anthropic.com/v1/organizations/workspaces/$WORKSPACE_ID/members/$USER_ID \
    -H 'Content-Type: application/json' \
    -H 'anthropic-version: 2026-10-21' \
    -H "Authorization: Bearer $ANTHROPIC_API_KEY" \
    -d '{
          "workspace_role": "workspace_admin"
        }'
```

The `-d` flag makes curl send the POST that this endpoint expects. A 200 response returns a `BetaWorkspaceMember` object, where Sofia can confirm that `workspace_role` reads `"workspace_admin"` for her co-founder's `user_id`.